NavigateAI builds AI copilots for construction field teams. It runs Claude Tag in about 90 Slack channels, covering alert triage, bug bashes, quick feature building and support escalations. Anthropic's Claude Tag guide for startups, dated November 13, 2026, reported that since June Claude had opened about 223 pull requests straight from NavigateAI's Slack threads. Of those, 134 had merged, with a median of two hours from open to merge.